**Why don't Claude's bounding boxes line up with my original image?**

*Large image in through the Claude API, box coordinates out. The boxes are shifted. Why?*

The likely cause is resizing. For bounding boxes, points, and other pixel positions, Claude returns absolute pixel coordinates measured against the image it processes, which is the version after any resizing. If your upload was downscaled to fit the model's limits, those numbers don't refer to your full-size file. There are two fixes: pre-resize the image yourself before sending it, or rescale the returned coordinates to match the original. Even with the scale corrected, Claude's coordinate and localization outputs are approximate, so verify them before your application relies on them.